**My admin turned on code finding in Claude Desktop on 3P. It worked on one site but not when I logged in to GitHub. Why, and do I get a say when it does find a code?**

You do. When Claude finds a one-time sign-in code in Claude Desktop on third-party (3P), version 20.10192.0 or later, the secure sign-in form shows where the code came from. Choose **Fill in** to use it, or **Type it instead** to enter it yourself. GitHub is one of the exceptions: Claude offers no code on the sign-in pages of Google, Apple, Microsoft, Okta, Auth0, or GitHub. The same goes for bank and payment service sites that Claude Desktop recognizes, and for scheduled runs.